Viewing the clips information of a sub-account has its own permission among Zoom's classic OAuth scopes. Only one API, List all clips, is tied to it. In the reference file `skills/oauth/references/classic-scopes.md` of the Zoom plugin in Anthropic's `anthropics/knowledge-work-plugins` repository, this permission appears under the Zoom Clips heading with the name `clips:read:master`.